**The egress gateway and credential replacement timing**

The egress gateway adds one check when you look for exposed secrets in self-hosted Claude Managed Agents. Among your `environment_variable` credentials, find those whose value contains `%25` or ends in `%2`, because sandbox code could read them. Wait to replace them until every egress gateway has been upgraded. That order keeps the replacement values from being exposed in the same way.